**A seven-slide pitch with no designer available**

Priya runs business development at a small logistics firm. A prospect wants a proposal next week, and her usual method is to copy an old slide file and nudge text boxes around until late at night.

Claude can build the whole presentation deck for her. She describes the proposal's content and her design preferences in a conversation, and Claude produces a complete deck with slide layouts, data visualizations and consistent typography.

Priya should not send that first version to the prospect. It is a draft rather than the finished deliverable, so she plans for a few rounds of revision. She reviews the slides, tells Claude what works and what needs adjusting, and repeats until the deck meets her standards. The conversation can continue for as long as the work requires.